Skepticism often turns to excitement when finance users first see something usable come out of an AI platform, and the change tends to last after they validate the results. Strib Walker, Head of Product at Rogo, made that observation about his company's customers in a Q&A with Anthropic. He framed the benefit as new workflows and not only faster ones: complete decks and financial models can be drafted and revised far earlier, and several directions can be pursued in parallel on Rogo without the usual time constraints.